A trade magazine runs two Claude Opus 5.5 features, long industry briefings and a short expert-answer box, and has engineering time to speed up only one. The candidate fix tells the agent that time matters and shows it an elapsed-seconds clock such as `[elapsed 252s]` before each request.

Anthropic's single-agent measurements point to the briefings for the larger saving. On DRACO, a deep-research benchmark, the typical task took 47% less time at 60% lower cost, and average cost per task fell from $1.13 USD to $0.44 USD. On Humanity's Last Exam (HLE), whose questions have exact answers, the typical question took only 14% less time at 9% lower cost.

The research saving had a price: the DRACO score was 4.1 points lower on a 0 to 100 scale (95% interval 2.9 to 5.2 lower). Editors need to decide whether that loss is acceptable.